**Dates, notice periods, caps, percentages: which tabular-review column types?**

Four types in the `tabular-review` skill (the `corporate-legal` plugin of Anthropic's `anthropics/claude-for-legal` repository) cover those, each fixing the format of a column's answers. Use `date` for an effective date, expiration or termination notice deadline; it returns an ISO date. Choose `duration` for a term length, notice period or survival period, and it returns a number plus a unit. Caps, thresholds, fees and purchase price references belong in `currency`, which returns a number plus a currency code. Counts, percentages and page references go in `number`, which returns a bare number. A termination notice deadline is therefore a `date`, while a notice period is a `duration`.